Step 5 of receive mode in `/ip-legal:cease-desist`, a skill in the ip-legal plugin of Anthropic's claude-for-legal repository, is called deadline triage. Receive mode handles a cease-and-desist letter that someone else has sent to the user. The step tracks three kinds of deadline. The first is the date the sender states in the letter. The second is the recipient's own internal decision deadline. The third is the set of legal deadlines: the statute of limitations on any underlying claim, contractual cure periods and forum-specific timelines.